A developer with an ordinary workload and no special model or feature in mind has a recommended answer when configuring Claude in Microsoft Foundry. The option that suits most workloads also offers the wider choice of deployment type, since both Global Standard and US Data Zone Standard are supported on it. In exchange, it covers a subset of Claude models, namely some from the Opus, Sonnet, and Haiku families. That hosting option is called Hosted on Azure.